**Do I need a separate parser for replies to image requests?** *My code already handles Claude's text responses from the Messages API.*

The parser you have will do. A request containing an image returns an ordinary assistant message whose `content` holds a `text` block. Here is the response from Anthropic's vision example, in which `claude-opus-5-6` got one JPEG and the question "What is in the above image?" The text is shortened to its first sentence.

```json
{
  "type": "message",
  "role": "assistant",
  "content": [
    {"type": "text", "text": "This image is a beautiful minimalist/flat-design illustration of a sunset landscape."}
  ],
  "model": "claude-opus-5-6",
  "stop_reason": "end_turn",
  "usage": {"input_tokens": 1030, "output_tokens": 350}
}
```

That request consumed 1030 input tokens and 350 output tokens and stopped with `end_turn`. Those counts describe this one example, so read `usage` on your own responses.